**Porting a Ruby snippet for Claude Platform on AWS to PHP. I assume `aws_region` and `workspace_id` carry over as they are?**

They change. PHP's named arguments are camelCase: `awsRegion:` and `workspaceId:`. The class name differs as well, and in PHP it is `Anthropic\Aws\Client`. Require both packages:

```
composer require anthropic-ai/sdk aws/aws-sdk-php
```

Pass the AWS region and the Claude workspace ID explicitly:

```php
$client = new Anthropic\Aws\Client(awsRegion: '...', workspaceId: '...');
```

Or set `AWS_REGION` and `ANTHROPIC_AWS_WORKSPACE_ID` in the environment and pass nothing:

```php
$client = new Anthropic\Aws\Client();
```

Claude Platform on AWS requires both values and has no fallback for either one.